**The MCP message with a `method` and no `id`**

A JSON-RPC message that carries `jsonrpc: "2.0"` and a `method` string, possibly with a `params` object, but has no `id` matches one particular message type in the Model Context Protocol (MCP), version 2026-07-28:

```typescript
{
  jsonrpc: "2.0";
  method: string;
  params?: {
    [key: string]: unknown;
  };
}
```

The missing ID is mandatory, since the protocol forbids adding one to this kind of message. This structure is the notification, the one-way message that a client or server sends and that the receiver never answers.